Claude Opus 3 was trained on data up until August 2023. Of the 14 models whose training dates Anthropic lists in the Claude Help Center, Opus 3 has the earliest knowledge cutoff, the date to which a model's training data extends. It may not be aware of events or information from after August 2023, and it may not have accurate information about more recent events.